`option.WithResponseInto(&response)` receives the address of a `*http.Response` variable, and the Anthropic Go SDK stores the raw HTTP response of that Claude API request in it. The method's normal return value is unchanged, so the parsed message and details such as the status code and headers are both available afterward.

```go
var response *http.Response
// params is an anthropic.MessageNewParams value
message, err := client.Messages.New(context.TODO(), params,
	option.WithResponseInto(&response),
)
if err != nil {
	panic(err)
}
fmt.Printf("%+v\n", message.Content)
fmt.Printf("Status Code: %d\n", response.StatusCode)
```